**Safety Case endpoints: which keys get in?**

*And does a key that works there also work for projects and groups?*

The Safety Case endpoints of Claude's Compliance API accept some Compliance Access Keys and Console Admin API keys. Take "some" literally: holding a key of either type doesn't guarantee access.

Success there doesn't carry over to projects or groups. Outside three special cases, every Compliance API endpoint requires a Compliance Access Key with the relevant scope, so a Console Admin API key won't do for them. The special cases are Safety Cases, the Activity Feed (open to any key with `read:compliance_activities`), and reading a flagged message (done with an access token). Claude Platform on AWS and Claude Models on Google Cloud (Anthropic managed) organizations call the Safety Cases API with platform credentials.